**Once I add a final result to my last `user` message, is the wait answer in there redundant? Can I delete it?**

I had dropped Claude's response, so I'm reusing that message.

**Answer:** Keep it. With async tools on the Claude Messages API, the wait call's answer records how that wait ended, and the message's other blocks stay unchanged too. A message holds only one result per call. If Claude replied with an empty response to job 12's first running result and the job then finished, the final result alone replaces the running block:

```json
{
  "role": "user",
  "content": [
    { "type": "tool_result", "tool_use_id": "toolu_01", "content": "Job 12: 227 passed, 1 failed: test_login" }
  ]
}
```

If you send `thread`, check its limits before changing an earlier message.